Six skills divide up Chatway support work in one Claude marketplace plugin: replies (`chatway-ai-reply-assistant`), channel setup (`chatway-connect-channels`), customer history (`chatway-customer-context`), event subscriptions (`chatway-real-time-events`), routing to agents (`chatway-smart-routing`) and conversation analysis (`chatway-support-insights`). Alongside them is a Chatway connector whose address is `mcp.chatway.app`. The plugin that includes all seven components is WooCommerce Customer Support by Chatway.